Mateo has already rewritten a confusing paragraph of a Model Context Protocol (MCP) guide on his laptop, and he would like his wording to be used and his name attached. He is not a member of the `modelcontextprotocol` GitHub organization, so he cannot open a pull request on the specification repository himself. There is still a way to supply the change. After raising it in an issue or a working group's channel, he pushes a branch to a fork, or to a working group repository that he can write to. Each change is kept to one concern, so an unrelated correction he spotted is handled separately. The repository's CONTRIBUTING.md covers setup and checks. Mateo then links the branch in that same issue or channel and asks a member or maintainer to open a pull request that credits him.